**Two routes for a tool that nobody knew about on the first request**

An agent on the Claude API may find a new tool hours into a session. On models with preserved thinking, rewriting `tools` risks invalid thinking, so the route depends on the platform's beta headers. Where `inline-tools-2026-09-15` is missing, the tool goes last in `tools` with `defer_loading: true`, an addition that isn't a change, and is then offered by name under `mid-conversation-tool-changes-2026-07-01`. Where the header is available, a `role: "system"` message supplies `name`, `description` and `input_schema` directly, a method that also handles an altered schema. Its `content` holds:

```json
{"type": "tool_addition", "tool": {"type": "tool_definition", "definition": {...}}}
```